`IZoomVideoSDKLiveStreamHelper` handles live streaming in the Zoom Video SDK for Linux, which can stream sessions to RTMP endpoints such as YouTube. The SDK object, `video_sdk_obj`, supplies it through `getLiveStreamHelper()`. Once `canStartLiveStream()` returns `ZoomVideoSDKErrors_Success`, the app calls `startLiveStream()` with three arguments: an RTMP URL, a stream key and a broadcast URL. The Zoom plugin's video-sdk/linux skill (anthropics/knowledge-work-plugins) shows it with placeholder values:

```cpp
IZoomVideoSDKLiveStreamHelper* ls = video_sdk_obj->getLiveStreamHelper();
if (ls->canStartLiveStream() == ZoomVideoSDKErrors_Success) {
    ls->startLiveStream("rtmp://...", "stream-key", "broadcast-url");
}
```